**I'm scripting credential creation against our self-hosted Claude Managed Agents server. What extra validation should I expect for environment variable credentials?**

Your server enforces rules of its own, and it refuses a request that breaks one with a `400` error that names the offending field. Two of those rules cover these fields:

- `networking` must have the type `limited`. Each host in its `allowed_hosts` must also be on the server's `egress.allowed_hostnames` list, which holds the hosts that the egress gateway connects to.
- `injection_location` is required, and its JSON value must be `{"header": true}`.

So a credential for `api.github.com` fails until that hostname is on the server's list. These two aren't the only rules, so have your script log the field name from any `400`. The server also accepts these credentials only while the egress gateway is on.